The Usage and Cost Analytics API on Claude Platform is called from the Anthropic Python SDK through the `beta` namespace. This request covers one week for one workspace, in one-day buckets, and each row exposes a start time, a workspace ID and a token total:

```python
import anthropic

client = anthropic.Anthropic()

rows = client.beta.organization.analytics.usage.list(
    starting_at="2026-09-01T00:00:00Z",
    ending_at="2026-09-08T00:00:00Z",
    time_bucket_width="1d",
    workspace_ids=["wrkspc_01JwQvzr7rXLA5AGx3HKfFUJ"],
    group_by=["workspace_id"],
)

for row in rows:
    print(f"{row.starting_at} {row.group.workspace_id}: {row.usage.total_tokens}")
```